**Knowing a new MCP server works on its own**

Before registering a freshly written MCP server (a program offering Claude callable tools) with Claude Code, confirm that it answers without any help from Claude. The recommended order is to launch the server first and then act as the client yourself, sending the same `tools/list` and `tools/call` messages that Claude would send. The tool for this manual check is `curl`. Here it invokes a `roll_dice` tool on a local Streamable HTTP server written in JavaScript:

```bash
curl -sS -X POST http://localhost:3000/mcp \
  -H 'Content-Type: application/json' \
  -H 'Accept: application/json, text/event-stream' \
  -d '{"jsonrpc":"2.0","id":3,"method":"tools/call","params":{"name":"roll_dice","arguments":{"sides":20,"count":3}}}'
```